**Q: FullEnrich Search and Reverse Email Lookup: where does the data come from, and what's FullEnrich's GDPR role?**

Both services use professional profile data that FullEnrich obtains from data providers. On its Claude marketplace listing, FullEnrich states that for Search and Reverse Email Lookup it acts as an independent controller and relies on legitimate interests under the General Data Protection Regulation (GDPR). It points to its Privacy Policy at https://fullenrich.com/privacy-policy for the description.

This differs from Waterfall Enrichment, FullEnrich's sequential lookup across third-party providers, which it processes on the customer's instructions under its Data Processing Agreement. The independent controller role does not remove the customer's own duties: FullEnrich says customers remain responsible for their own lawful use of the results.